Two identifiers are printed by the Python program below: the new custom skill's ID and the ID of its latest version. The skill, self-authored expertise for Claude Managed Agents (beta), starts out as the local directory `example_skill`.

```python
import anthropic
from anthropic.lib import files_from_dir

client = anthropic.Anthropic()

skill = client.skills.create(
    files=files_from_dir("example_skill"),
)

print(f"Created skill: {skill.id}")
print(f"Latest version: {skill.latest_version_id}")
```

The upload itself is done by `client.skills.create` in the Anthropic Python SDK, with `files_from_dir` providing its `files` argument.